**Q: My understanding is that connecting our own key in Claude Enterprise doesn't reach back and cover the chats and files we already have stored. Have I got that right?**

You have. With customer-managed encryption keys (CMEK) for Claude Enterprise, the only content encrypted with your key is content stored after your organization's Owner or Primary Owner connects it. Anything stored before that point is not encrypted with the customer-managed key. The moment that matters is the key connection, which comes after Anthropic enables CMEK for the organization. From then on, certain new Claude data at rest, such as chats, projects, and files, is encrypted with the key in your own cloud account instead of a key Anthropic manages.